Priya's quarterly review has a slide counting how many reports the team's Claude monitoring agent produced. A colleague points out that a pile of reports proves little if none led anywhere.

For the Stage 6 (Maintain) monitoring loop, the AI-native SDLC playbook names two lagging indicators, meaning measures of results that show up later. The first is the share of findings that become merged fixes. Priya gets it by comparing the triage queue, where the agent's `intent.md` findings wait for a decision, with the actual PR history.

The second is the number of repeat incidents of the same class. Each shipped fix adds an eval, a test case that protects against that incident recurring, so repeats should fall as the eval suite gains cases. Her slide now shows those two measures: findings turned into merged fixes, and repeat incidents by class.